A vending machine operator's engineers built their own loop in Java. It watches for the agent's requests to issue a restocking order, runs each one immediately and posts the answer. A reviewer asks whether the loop skips anything that Anthropic's worker does.

It does. The loop is a hand-written worker for a Claude Managed Agents (beta) self-hosted sandbox, and the restocking action is a custom tool, requested through `agent.custom_tool_use` events. Custom tool calls have a permission outcome. The SDK worker, `EnvironmentWorker`, acts on that outcome for each call in certain SDK versions, and a worker you write yourself should do the same.

The Java loop therefore needs to check each call's permission outcome and act on it, executing the restocking code only for a call that is allowed. Switching to `EnvironmentWorker` would mean leaving Java, because only the Python, TypeScript and Go SDKs have it.